Grading rubrics at a coding bootcamp are applied by a review agent built on Claude Managed Agents with Claude Haiku 4.5. An instructor finds some reviews shallow and asks the developer to give the model more room to reason before it scores a submission. The developer goes looking for a number to raise.

No such number is exposed. On Claude 4.5 models, such as Claude Haiku 4.5 and Claude Opus 4.5, Managed Agents uses extended thinking, the mode in which Claude thinks against a token budget. Managed Agents fixes that budget, and the developer cannot raise or lower it. The `budget_tokens` field belongs to Messages API requests that set the thinking `type` to `"enabled"`, a deprecated mode; an agent has no `thinking` field to put it in.

On models other than Claude 4.5, Managed Agents uses adaptive thinking instead, where Claude determines whether and how much to think.